Can a Sonnet, Haiku or Opus model have its tool inputs held to a JSON Schema on the Claude API? The Haiku models that can are `claude-haiku-4-5-20251001` and `claude-haiku-5-5`. For Sonnet, the list is `claude-sonnet-4-6`, `claude-sonnet-5`, `claude-sonnet-5-5` and `claude-sonnet-5-6`. Opus has seven: `claude-opus-4-5-20251101`, `claude-opus-4-6`, `claude-opus-4-7`, `claude-opus-4-8`, `claude-opus-5`, `claude-opus-5-5` and `claude-opus-5-6`. Each of them supports strict tool use, requested with `strict: true` on a tool definition.